**Claude Desktop sign-in and the device sign-in approval page (Claude for Government)**

The device sign-in approval page in Claude for Government was updated in release 2026.09.22.1 to name the application that asked to sign in. It also began warning when the request came from a different network address than the browser showing the page. In that release, Claude Desktop sign-in changed too: signing in right after another app sign-in in the same browser began going through the identity provider, and the member may be asked which account to use.